**Q: Hi! I do most of my work in Jupyter and I'm curious whether an agent can change just one cell, or add a new one. What does that call look like?**

It can, through the `NotebookEdit` tool in the Python Agent SDK. Two inputs are required: `notebook_path`, the absolute path to the Jupyter notebook, and `new_source`, the new source for the cell. The rest are optional. `cell_id` identifies the cell to edit, `cell_type` is `"code"` or `"markdown"`, and `edit_mode` chooses the operation from `"replace"`, `"insert"` or `"delete"`.

```python
{
    "notebook_path": "/home/dev/analysis.ipynb",
    "new_source": "# Results",
    "cell_type": "markdown",
    "edit_mode": "insert",
}
```